A freelance developer named Tomás is writing his first agent configuration and wonders which model settings he is allowed to type in himself and which ones he can only look at afterward.

The answer lies in the `model` block of `anthropic_beta_bedrock_agent`, the Anthropic Terraform provider's resource for a Managed Agents agent on Amazon Bedrock. One attribute there is required: `id`, the model's inference profile ID. One attribute is optional: `effort`, which controls how hard Claude works on each inference call. The remaining two, `inference_geo` (the geographic region for inference) and `speed` (the inference speed mode), are read-only, so Tomás does not set them in his configuration. The smallest valid block is a single line:

```terraform
model = { id = "us.anthropic.claude-sonnet-5-5" }
```

The `us.` prefix matters, since Amazon Bedrock refuses a plain model name such as `claude-sonnet-5-5` with a 400 error.